# Glossary of Identifiers in Anthropic's Claude Ticket Classifier

These entries explain names found in Anthropic's ticket routing example. Snippets use the Python SDK.

**`classify_support_request()`** is the function that wraps the call to Claude. TypeScript, Go, Java and PHP spell it `classifySupportRequest()`, and C# spells it `ClassifySupportRequest()`.

**`ticket_contents`** is the string holding the customer's request. It becomes `ticketContents` in TypeScript, C#, Go and Java, and `$ticketContents` in PHP.

**`summary_and_intent`** holds the text of Claude's reply. It is drawn from the first block of `message.content` with type `text`, and it is `""` when no such block exists.

```python
summary_and_intent = next(
    (block.text for block in message.content if block.type == "text"), ""
)
```

**`intent_match`** is the result of searching that text for the category label. Its counterpart, `summary_match`, uses the pattern `r"<summary>(.*?)</summary>"` with the same `re.DOTALL` flag.

```python
intent_match = re.search(r"<intent>(.*?)</intent>", summary_and_intent, re.DOTALL)
```

**`intent`** is the trimmed label. When the reply lacks the tag, the search finds nothing and the variable is set to an empty string, with no error. `summary` behaves the same way.

```python
intent = intent_match.group(1).strip() if intent_match else ""
```

**`usage`** appears in the evaluation version and reports the input and output tokens of the call. It is assigned from `message.usage` ahead of the `stop_reason` check and returned even for a declined ticket, as `"", "", False, usage`. The reason is that some refusals are billed, so their tokens are needed for the cost calculation.